A school timetabling vendor prototyped its agent in Python, where switching off a built-in tool took a one-line dictionary. Its C# developer, porting the code, finds that a loose bag of keys won't fit the list and looks for a generic settings class.

In Claude Managed Agents (beta), the per-tool settings of the built-in toolset live in `configs`, spelled `Configs` in C# and Go. The SDKs type each entry as a union: one member for every built-in tool, told apart by `type` (`Type` in C# and Go). Where an SDK takes typed values instead of dictionaries or hashes, the element type of the list is that union. The developer therefore builds the `bash` entry from the member type for `bash`, and the `write` entry from the member type for `write`. The serialized JSON is unchanged:

```json
{
  "type": "agent_toolset_20260401",
  "configs": [
    { "name": "bash", "enabled": false },
    { "name": "write", "enabled": false }
  ]
}
```